`unity-zoom-video-sdk-0.0.2-beta.zip` is the package for the Zoom Video SDK Unity wrapper, as recorded in the Unity versioning and compatibility reference of the video-sdk skill. That skill belongs to the partner-built Zoom plugin in the anthropics/knowledge-work-plugins repository, a Claude plugin for planning, building and debugging Zoom integrations. Inside the zip archive is `ZoomVideoSDK.unitypackage`, which the reference describes as the wrapper bundle. Both file names appear under the reference's "Package evidence" heading.